Claude Code v2.1.285 and Claude Desktop v2.19675.0 are the oldest releases accepted once a Claude Enterprise organization has the HIPAA configuration. Updating only one app isn't enough where people use Claude Code in the terminal and also use Claude Desktop, because each has its own floor to meet. Administrators should expect the floors to move upward, as Anthropic increases the required version over time. The requirement comes from the HIPAA configuration, the setting for organizations with a Business Associate Agreement that handle protected health information.